**Matching the answer to the account question in Common Room**

"Tell me about Datadog" calls for the full property set and a briefing, whereas "Who owns the Snowflake account?" calls for just the relevant properties and 1–3 sentences. "Is Stripe a good fit?" means fetching data and reasoning over it, and "Who are we missing at acme.io?" is a buying-committee question. When data is thin, Claude states what Common Room holds, then uses web search for limited data or, for no record, Prospector, which holds companies not in the workspace. These are the five interaction patterns in Step 1 of the Common Room plugin's `account-research` skill.